PulseAudio, which the Zoom Video SDK for Linux needs for raw audio functions, is installed in two steps in the Linux setup guide of the Zoom plugin for Claude (anthropics/knowledge-work-plugins repository). The first command runs an `apt` update, and the second installs the `pulseaudio` package. Both are run with `sudo`:

```bash
sudo apt update
sudo apt install -y pulseaudio
```